**My employer just invited me to our Claude Enterprise workspace. Do I export my personal account and upload it there to bring my work along?**

An export isn't needed for this. When you join a Claude Team or Enterprise organization, you can bring much of your personal work directly into the organization's workspace.

Check two limits first. The move works only if you use the same email address for your personal account and for your organization, so an account registered to a personal address can't be moved into an organization where you use a different work address. Also, not everything moves, so expect some of your work to be left out of the transfer.